When a patent examiner objects that an invention is obvious, the objection is called a 103 rejection. Building a response to one was among the tasks Claude had to complete when it was tested for patent work, alongside locating a single claim limitation within hundreds of pages of earlier patents. The company that set these tests was Solve Intelligence, according to Anthropic's case study, and a model earned its place only by getting them right.